# Auditing a Workload Inventory Before Building Evals From Traces

An evaluation team wants to build evals from real Claude traffic, which is one purpose of OpenTelemetry tracing on Claude Platform. The others are debugging failed or slow requests and tracking token spend and latency, and the traced activity is Messages API requests, tool uses, and Managed Agents sessions. The team plans to use API tracing, where the Claude API produces the spans, so it checks each workload twice.

**Check one: the model.** The feature is stable and supports:

- Haiku: `claude-haiku-5-5`, `claude-haiku-4-5-20251001`
- Sonnet: `claude-sonnet-5-6`, `claude-sonnet-5-5`, `claude-sonnet-5`, `claude-sonnet-4-6`
- Opus: `claude-opus-5-6`, `claude-opus-5-5`, `claude-opus-5`, `claude-opus-4-8`, `claude-opus-4-7`, `claude-opus-4-6`, `claude-opus-4-5-20251101`
- Mythos: `claude-mythos-5-2`, `claude-mythos-5-1`, `claude-mythos-5`, `claude-mythos-preview`
- Fable: `claude-fable-5-2`, `claude-fable-5-1`, `claude-fable-5`

**Check two: the platform.** API tracing, by itself or with tracing from the Anthropic SDK, is supported on the Claude API, Claude Platform on AWS, and Claude Models on Google Cloud (Anthropic managed). Four more platforms list the overall OpenTelemetry feature as stable without being listed for API tracing: Amazon Bedrock, Amazon Bedrock (bedrock-runtime), Claude Models on Google Cloud (Google managed), and Microsoft Foundry.

**Results.**

| Workload | Model | Platform | Outcome |
| --- | --- | --- | --- |
| Ticket triage | `claude-haiku-5-5` | Claude Platform on AWS | Passes both checks |
| Contract drafting | `claude-opus-4-8` | Claude API | Passes both checks |
| Summaries | `claude-sonnet-5` | Amazon Bedrock | Model supported, platform not listed for API tracing |
| Search helper | `claude-fable-5-1` | Google Cloud (Google managed) | Model supported, platform not listed for API tracing |

The last row needs care, because only the Anthropic managed variant of Claude Models on Google Cloud is listed for API tracing.